A developer at a procurement software firm has just applied from the AWS CLI to keep customers' Claude requests on Amazon Bedrock from being stored. He holds an `applicationToken`, but a colleague is the admin who can accept the terms. His plan is to paste the bare token into a busy team channel.

For zero data retention (ZDR) for end customers on Amazon Bedrock, the token is placed inside a link to the Anthropic Verification Portal:

```text
https://portal.anthropic.com/partner-login/aws#applicationToken=<application token>
```

The link has to reach the admin as a secret, which makes the open channel unsuitable, and it works for an hour. Along with it he sends three things: the AWS account ID, the Anthropic organization the admin should sign in to, and the instructions for linking the account and accepting the terms, which the admin has 10 minutes to do once the portal opens.